Grading week is approaching, and a business studies coordinator has a gap in her marking scheme. Students worked with AI all term, yet the scheme scores only the final report and says nothing about how they collaborated or what they learned from it.

Claude Academy's Teaching AI Fluency course covers how to assess AI Fluency in students, in the lesson that follows "The Description-Discernment loop". That lesson teaches instructors to apply three kinds of assessment strategy: outcome-based, process-based, and reflection-based. It also teaches them to create rubrics that capture the 4D competencies. The course's two loops are Delegation-Diligence, for responsible design and decision making, and Description-Discernment, for iterative interaction with AI. The coordinator's current scheme looks only at the outcome, so the process and reflection strategies are the parts of that lesson that speak to her gap.